A freshly created user profile may need a minute or longer before Google Cloud has it. That delay matters to platforms onboarding end customers to Enterprise Frontier Safeguards (EFS, in beta) on Claude Models on Google Cloud (Google managed), where each request identifies the end customer by profile ID. Whether the request names a profile, and whether that profile is active, is the check to run when a request fails with `storage_not_approved`.